# Code review: semantic search with the `voyageai` Python package

This pull request adds document retrieval to a Claude-based assistant. Because Anthropic has no embedding model of its own, the author used Voyage AI embeddings, which are vectors that represent the meaning of text.

```python
doc_embds = vo.embed(documents, model="voyage-4").embeddings
query_embd = vo.embed([query], model="voyage-4", input_type=None).embeddings[0]
```

**Blocking: set `input_type` on both calls.** The first call omits it and the second passes `None`. Neither is appropriate for retrieval or RAG. Label documents as `"document"` and queries as `"query"`, since doing so can yield better dense representations and better results.

The parameter works by adding a prompt in front of the text before embedding. A query is prefixed with `"Represent the query for retrieving supporting documents: "`, and a document with `"Represent the document for retrieval: "`.

Suggested version:

```python
import numpy as np
import voyageai

vo = voyageai.Client()

doc_embds = vo.embed(documents, model="voyage-4", input_type="document").embeddings
query_embd = vo.embed([query], model="voyage-4", input_type="query").embeddings[0]

similarities = np.dot(doc_embds, query_embd)
print(documents[np.argmax(similarities)])
```

**Suggestion: score with a dot product.** The description proposes benchmarking cosine similarity, dot product, and Euclidean distance to see which ranks best. All three work with Voyage AI embeddings, but these vectors are normalized to length 1. Cosine similarity is then equivalent to the dot product, and Euclidean distance gives the same ranking as cosine similarity. The dot product is quicker to compute than cosine similarity, so the code above uses `np.dot`.

**Approved: model choice.** Among the general-purpose models, `voyage-4` is the balanced option. Switch to `voyage-4-large` if best quality becomes the goal, or to `voyage-4-lite` for the lowest latency and cost.